**Keeping a session's spend cap while updating it**

To update a Claude Managed Agents session without touching its spend cap, send the request with no `budget` argument at all. An absent `budget` tells the platform to preserve the current cap. Writing `None` as a stand-in for "no change" does the opposite, because `None` is read as a deliberate instruction to drop the cap, and a dropped cap cannot be restored on that session. Python code that calls `client.beta.sessions.update` should therefore include `budget=None` only when removal is intended. This applies under the `managed-agents-2026-04-01` beta with `anthropic>=0.121.0`.